A bakery chain's ordering agent depends on a seasonal menu file that a Python job loads each quarter. In spring the load succeeded. In summer the same call came back with a `409`, and the old menu stayed in place.

The job writes to a Claude Managed Agents memory store (public beta, `agent-memory-2026-07-22` header), a persistent collection of text files called memories. `client.beta.memory_stores.memories.create` creates a memory at the given `path` and does not overwrite one. When the path is already occupied, the call returns `409` with `memory_path_conflict_error`, and the error includes `conflicting_memory_id`, the ID of the memory already there.

Changing an existing memory is the job of `memories.update`, which addresses it by its `mem_...` ID. With the ID from the error held in a variable, the summer load becomes:

```python
client.beta.memory_stores.memories.update(
    conflicting_memory_id,
    memory_store_id=store.id,
    content="Summer menu: peach tart, lemon loaf.",
)
```